**Do I need a type switch to print text from the Go tool runner?**

So I'm moving my chat demo to the streaming tool runner, and I was about to filter event types before printing. Is that needed to keep non-text events out of the output?

**Answer:** You can skip the filter. With the Anthropic Go SDK's beta streaming tool runner, `event.Delta.Text` is empty unless the event is a text delta, meaning an incremental piece of Claude's text. Printing it for every event therefore outputs just the streamed text:

```go
for events, err := range runner.AllStreaming(ctx) {
    if err != nil { log.Fatal(err) }
    for event, err := range events {
        if err != nil { log.Fatal(err) }
        fmt.Print(event.Delta.Text) // empty unless the event is a text delta
    }
}
```

The `runner` here comes from `client.Beta.Messages.NewToolRunnerStreaming`. For other events, `fmt.Print` receives an empty string and writes nothing.